Birdwatchers paste field notes into a club app, and Claude Sonnet 5.5 tallies them as one JSON record per species. Structured outputs (schema-matched JSON) aren't usable in this setup, so JSON is requested in the prompt and often follows some prose.

The parser should read only `text` blocks and treat `stop_reason` `"max_tokens"` as failed. It tries a parse at each `{` or `[`, then continues from the end of any value that parses, so nested values aren't counted separately. A single answer is the last value found. For several records, it keeps the last run separated only by spaces, commas or line breaks. In Python:

```python
import json

def last_run(text):
    decoder = json.JSONDecoder()
    run, prev_end, i = [], 0, 0
    while i < len(text):
        if text[i] not in "{[":
            i += 1
            continue
        try:
            value, end = decoder.raw_decode(text, i)
        except json.JSONDecodeError:
            i += 1
            continue
        if text[prev_end:i].strip(" ,\r\n"):
            run = []
        run.append(value)
        prev_end = i = end
    return run
```